Bootstrap parameter updates and compliance with CSP (Content Security Policy) each have a dedicated skill in UI5 Modernization, the claude.com marketplace plugin for SAPUI5 and OpenUI5 apps. Updating bootstrap parameters is the job of `/fix-bootstrap-params`, while CSP compliance belongs to `/fix-csp-compliance`. Like the plugin's other fix skills, both use the UI5 linter for detection and for verification.